Every Monday, a search analyst receives a list of topics where AI assistants never mention his employer's brand. Finding the holes is quick, but someone still has to fix each one by hand, and he wonders whether any vendor intends to take on that second step.

AirOps, a platform that helps marketing teams understand how their brand shows up in AI search, stated that aim in Anthropic's customer case study about the company. AirOps was building toward a future in which its agents move from surfacing gaps in AI search visibility to acting on them autonomously, with the right human checkpoints built in. The case study presents this as a direction, not as a finished capability: the agent runtime, built on Claude and the Claude Agent SDK, was then in alpha.